Explaining in words which element of a design should change takes longer than pointing at it. A user can instead click the exact spot on the canvas and write something like "Change this to a dropdown instead of radio buttons." Claude Design calls these inline comments. They sometimes vanish before Claude has read them, which is a known intermittent problem, and putting the same feedback into the chat gets around it.